Where does a role description like "You are a senior code reviewer" belong when you call Claude Managed Agents with cURL? It goes on the agent, which must exist before any session can use it. The create-agent request carries the text in its `system` field, a plain string placed beside `name`, `model` and `tools` and not nested inside any of them.

```bash
curl -X POST https://api.anthropic.com/v1/agents \
  -H "Content-Type: application/json" \
  -H "x-api-key: $ANTHROPIC_API_KEY" \
  -H "anthropic-version: 2026-10-21" \
  -H "anthropic-beta: managed-agents-2026-04-01" \
  -d '{
    "name": "Code Reviewer",
    "model": "claude-opus-5-6",
    "system": "You are a senior code reviewer. Be thorough and constructive.",
    "tools": [
      {
        "type": "agent_toolset_20260401",
        "default_config": { "permission_policy": { "type": "auto" } },
        "configs": [
          { "name": "web_fetch", "enabled": false },
          { "name": "web_search", "enabled": false }
        ]
      }
    ]
  }'
```

One session may replace that prompt for itself alone by using the `agent_with_overrides` form of `agent`.